Claude in Chrome's autonomous mode, an experimental opt-in setting, saw its prompt injection attack success rate fall from 23.6% to 11.2% once Anthropic added safety mitigations, according to the company's August 25, 2025 report. Prompt injection refers to hidden instructions that trick an AI into harmful actions. Anthropic said the result was below the level of its existing Computer Use capability, in which Claude could see the user's screen but did not have the browser interface.